`claude-haiku-5-5` is the model ID for Claude Haiku 5.5 on most platforms: the Claude API, Microsoft Foundry, Claude Platform on AWS, and Claude Models on Google Cloud, in both its Google managed and Anthropic managed forms. Amazon Bedrock adds prefixes. The ID there is `anthropic.claude-haiku-5-5`, and on Amazon Bedrock (bedrock-runtime) it becomes `global.anthropic.claude-haiku-5-5`.